**Self-test: money and multiagent sessions in Claude Managed Agents (beta)**

A coordinator is an agent that delegates to other agents listed in its roster. Try each question before reading the answer.

**1. A Python session is created with the setting below. How much can it spend?**

```python
budget={"type": "limit", "max_list_cost": {"amount": "2500", "currency": "USD"}}
```

Twenty-five dollars. The `amount` field is a string in cents, so `"2500"` means $25.00 and `"500"` would mean $5.

**2. The agent has `"workflows": {"type": "enabled"}` and starts a workflow run. Is the run's cost outside that cap?**

No. Workflow runs are included in the session's limit. Since workflows stay enabled in the basic self-roster setup, the agent's `system` prompt should state when a run is warranted, for instance: "When a request needs dozens of sources read, start a workflow run that reads them in parallel and combines the findings."

**3. A coordinator on `claude-opus-5-6` lists a worker agent on `claude-haiku-5-5`. At which rates are the worker's tokens charged?**

At the Claude Haiku 5.5 rates. The roster holds only a reference, and the worker brings its own `model`, `system` and `tools`, so billing follows the worker's model.

**4. Why does moving delegated research to that worker make sense?**

Most of what a delegated researcher does is search, read and extract. That consumes many input tokens and demands little hard reasoning. With a small model doing the bulk reading, the large coordinator spends its tokens on planning the work, checking results and writing the synthesis.